Tomás built a quarterly export of connected-tool usage in Claude and found that March 31 was missing, because he had entered that day as the end of the period.

On the Claude API's beta Get Connector Usage endpoint, `ending_date` is exclusive, so covering the first quarter means naming April 1:

```
GET /v1/organizations/analytics/connectors?starting_date=2026-01-01&ending_date=2026-04-01
```

The value is a UTC date in YYYY-MM-DD format and is valid only together with `starting_date`. It can be at most today and at most 366 days after `starting_date`. If Tomás omits it, it defaults to today. That default is resolved once, when the first page is served, and reused for the rest of the pagination sequence, so the window stays fixed while he pages. The endpoint serves Claude Enterprise organizations and needs an API key with the `read:analytics` scope.